**Q: Our team usually writes up big decisions at the end of the quarter, once things calm down. Is that what Anthropic's product-management plugin recommends?**

No. The stakeholder-update skill in that plugin, published in the `anthropics/knowledge-work-plugins` repository, advises writing an Architecture Decision Record (ADR, a short document recording an important decision for future reference) close to when the decision is made, not weeks later. It also asks that the record say who was involved in the decision and who made the final call. Context deserves generous treatment, the skill says, because the people reading the ADR in the future will not have the context that the team has today.